Users of Dana's command-line travel assistant stare at an empty terminal while Claude works through several flight lookups, and some assume the program has frozen. Dana wrote it with the Anthropic Ruby SDK's beta tool runner (`client.beta.messages.tool_runner`), which executes Claude's tool calls in a loop, and it prints a reply only once that reply is complete.

The runner's `#each_streaming` method fits this problem because it shows text and tool calls as they happen, in real time. It yields a stream, and Dana iterates over that stream's events:

```ruby
runner.each_streaming do |stream|
  stream.each { |event| print(event.text) if event.respond_to?(:text) }
  puts "\nFinal: #{stream.accumulated_text}"
end
```

The `respond_to?(:text)` check prints only events that have text. Afterward, `stream.accumulated_text` returns all the text content blocks concatenated together, so the assistant can also show the finished wording.